A game studio's story-editing tool runs on Claude Mythos 5.1 with a large cached world bible. To stop it expiring while writers pause, a developer has been sending throwaway "are you there?" messages and paying for the replies.

The Claude API allows a cleaner prompt cache keep-alive on Claude Fable 5.2, Fable 5.1, Mythos 5.2 and Mythos 5.1. Leave the entry on the default 5-minute lifetime (TTL):

```json
"cache_control": {"type": "ephemeral"}
```

While the writer is idle, re-send the previous request shortly before the entry would expire, setting:

```json
"max_tokens": 0
```

This request reads the cached prefix, which resets the expiry timer. It bills only a cache read, priced at 0.025× base input on these models, and no output tokens. The timer runs from the start of the last request that wrote or read the entry, so schedule from that moment. Send it with `stream` off.